**Q: My Claude Managed Agents run uses several threads and lots of tools. Do I have to parse events myself to see who did what?**

Try the session viewer in the Claude Console first. Its redesign on August 19, 2026 added an Inspector panel with per-thread activity and per-tool statistics, which cover both halves of your question. The Inspector also showed the session's details and cost, the resources mounted in it, and the raw events for when you need the underlying data. Two other parts of the redesign helped with long runs: a timeline minimap, and a transcript grouped by model request, so you could read the session one request to the model at a time.